**Self-service analytics at Cyera: how the data layer behind Claude is built**

Cyera makes an AI security platform that finds and classifies enterprise data. Internally, its R&D staff mainly use Claude Code and everyone else uses Claude Cowork. In an interview published on claude.com, Steve Klementowski, Cyera's VP of AI, explained the data setup that lets employees run their own analysis through Claude.

The foundation is a semantic layer, meaning a set of defined and documented tables that give raw data a business meaning. Cyera's data engineering team built this layer over the company's go-to-market and enterprise data in Snowflake, and Cyera connected it directly to Claude. Klementowski put its size at 30 or 40 tables, "all very well defined and documented."

Access is divided in two ways. Each department has its own schema, which lets Cyera choose the tables that a department receives. Role-level security then keeps people from seeing data outside their region.

A third piece handles interpretation. Terms such as "monthly active users" or "ARR" need an agreed meaning, so Cyera packages that shared context as a Claude skill and includes it in every team plugin. The skill fires and loads the context before anyone queries Snowflake. Klementowski was candid about its maturity: "We haven't quite cracked context management in Cowork yet, but it seems to be working pretty well."

He also named the costs. Dashboards proliferate, and the interpretation of data can be off even with a great semantic layer. His judgment was that an answer pointing someone in the right direction is still worth having, and he called it "a very hidden velocity gain for the company."